Claude Managed Agents provides a harness that evolves alongside the model, which Anthropic's Applied AI team says lets teams focus on what will differentiate their agents: context management and domain expertise. The team argues that for most organizations, maintaining a harness is overhead that doesn't differentiate their product. Harnesses have to be tuned for certain model behaviors, and primitives like compaction, tool execution and caching work differently on Claude than on other models.